**When does anything go live or page a person?**

Activation waits until the last of five setup phases, and paging waits longer still, until a shadow mode has ended in which diagnoses are posted to a review channel to prove their reliability. Along the way, Claude hands over each phase's output at a gate and stops there for human sign-off. The phases, numbered 0 to 4, are Discover, Mine, Interview, Validate and Install, so Install (Phase 4) is the first point of activation. This is the setup sequence of the On-Call Kit, Anthropic's anthropics/oncall-kit repository for placing Claude in an incident channel.